The Conductor MCP server, a plugin in the Claude marketplace on claude.com, ends its tool list with seven entries. The first three are `suggest_title_and_meta_descriptions`, `suggest_internal_links` and `update_draft_internal_links`. The final four are content profile tools, named `create_content_profile`, `get_content_profile`, `list_content_profiles` and `update_content_profile`. These are among the tools that come with Conductor when it is added to Claude.